FTC Act § 5, GDPR Art. 33 and CCPA § 1798.100 are examples of statutory and regulatory references that are stable, well known and unlikely to have changed. When Claude cites a reference of this kind from model knowledge in a launch review, verification before using it to clear a launch is still called for, but it is a lower priority. The launch-review skill of the product-legal plugin, in Anthropic's claude-for-legal repository, labels such citations `[settled]`.